A platform administrator at a logistics firm is asked to let agents register a callback once and never renew it. The MCP server in question holds all registrations in process memory, and she wonders whether raising the time limit is enough.

It is not enough, according to the SDK guidance appendix (labelled non-normative) of SEP-3415, the MCP Events Extension (created 2026-10-05, status Final). In webhook mode, each subscription has a TTL, the lifetime that the server grants. Memory-only state works when TTLs are short, because clients refresh often and resubscribe after a restart wipes the subscriptions.

A server configured to grant long or no-expiry TTLs MUST instead persist subscriptions for the lifetime it grants. SDKs SHOULD refuse a no-expiry cap unless the author has wired up durable storage. She needs that storage in place first, and clients must end no-expiry subscriptions explicitly with `events/unsubscribe`.